**Q: Older Opus models on the Claude API: same price, same limits?**

Not quite, because two of them differ from the rest. Claude Opus 5, Claude Opus 4.8, Claude Opus 4.7 and Claude Opus 4.6 form a matching group at $5 input and $25 output per MTok (million tokens), each with a 1M-token context window and 128K max output.

Claude Opus 5.5 shares those limits but is cheaper, at $4 input and $20 output per MTok.

Claude Opus 4.5 is the exception on capacity. You pay the same $5 input and $25 output per MTok, yet its context window is 200K tokens and its max output is 64K tokens.